Pushing a hook, an `apiKeyHelper` or `statusLine` setting, or a proxy or base-URL variable through a Claude apps gateway policy isn't silent in interactive sessions. Neither is the telemetry-delivered `OTEL_EXPORTER_OTLP_ENDPOINT`, a sandbox binary path (`sandbox.bwrapPath`, `sandbox.socatPath`, `sandbox.ripgrep`), or a sandbox option that intercepts traffic, injects credentials, or weakens isolation, for instance `sandbox.network.tlsTerminate` or the proxy ports. Since these values come over the network, Claude Code asks each developer to accept them first through its security approval dialog.